The frontmatter of the skill template in Anthropic's single agent loop kit (`skill/templates/skill-template.md` in anthropics/single-agent-loop-kit) has two fields, each filled with placeholder guidance:

```yaml
---
name: short-kebab-case-name
description: What this covers and when to load it, in the words a user would use. One or two sentences. Must not sound like any other skill.
---
```

The `name` is short and in kebab-case, meaning lowercase words joined by hyphens. The `description` runs one or two sentences, states the skill's coverage and when to load it, borrows the user's vocabulary, and has to be distinct from every other skill's description.